Couples using a destination-wedding planner ask things like "find us somewhere dry." The developer can't know in advance how many rounds of weather lookups a conversation with Claude will need, so a hard-coded second request won't do.

In the Anthropic Rust SDK, which is in beta, the reply's `stop_reason` drives a loop. While it equals `Some(StopReason::ToolUse)`, the code appends Claude's reply, then the tool results as a user message, and sends the parameters again. Here `params` is mutable and holds a tool built from a `GetWeather` struct with a `city` field:

```rust
let mut reply = client.messages().create(&params).await?;
while reply.stop_reason == Some(StopReason::ToolUse) {
    let results = reply
        .tool_uses()
        .map(|call| {
            let GetWeather { city } = call.parse_input()?;
            Ok(call.result(format!("It's sunny in {city}")))
        })
        .collect::<anthropic::Result<Vec<_>>>()?;
    params = params
        .add_message(reply)
        .add_message(MessageParam::user(results));
    reply = client.messages().create(&params).await?;
}
println!("{}", reply.text());
```

Once the loop ends, `reply.text()` holds the final answer.